Finance Toolkit, a plugin in the Claude marketplace that gives AI assistants access to financial metrics, has a prerequisite for its financial data. A Financial Modeling Prep API key is required to access 30+ years of financial data through the plugin. The listing tells users where to obtain one: [jeroenbouma.com/fmp](https://jeroenbouma.com/fmp).